**Choosing the result you want from an alert channel**

Some on-call teams want a regular status post with a line for each service. Others want one specific alert diagnosed, or want to hear from Claude only when something has changed. Each need matches one of Claude Tag's three monitor-watch patterns: the scheduled one-line-per-service check, the single-alert diagnosis, and the changes-only standing watch. What Claude returns depends on the prompt, which is a Slack message to `@Claude` in an alert channel that has a Monitoring connection.